**Q: `agent_toolset_20260401` has a date in it like a model snapshot. Whenever a newer Claude model comes out, I'll need to bump that string too, correct?**

No, leave it as it is. In Claude Managed Agents, `agent_toolset_20260401` is the API identifier of the built-in agent toolset, the bundle that includes the file tools an agent uses to read and write memory. It is not a model alias, so it doesn't need updating when newer models ship. The model is chosen separately, through the `model` argument of `client.beta.agents.create(...)` in the Python SDK, for example `model="claude-sonnet-4-6"`. The toolset string goes in the `type` field of an entry in the `tools` list. Claude Managed Agents was in public beta as of April 2026, and the API may change before general availability.